Changing the Claude Code release channel does not require editing a settings file by hand. From the shell, these commands save whichever channel they name:

```bash
claude install stable
claude install latest
```

Inside Claude Code, `/config` offers **Auto-update channel**. Choosing stable records `"stable"` in user settings, and returning to latest deletes that entry. The key being written and removed is `autoUpdatesChannel`, which has no effect on Homebrew installs.